The Vercel plugin for Claude Code combines three things: the Vercel MCP, skills for Vercel's libraries and platform, and built-in sub agents. Andrew Qu, Vercel's Chief of Software, cited the plugin when asked how skills fit alongside MCP and memory. His view is that none of these replaces another. They all add up to more context for coding agents, so that people can work faster with the tools they already know.